Contract turnaround that once took over a week came down to hours after one commercial legal team member spent a few hours building a tool with Claude, Anthropic says. The tool takes negotiated terms and produces contracts ready for signature. Human review remains in place, since the builder continues to check anything that was negotiated. The company in this account is Gusto.